Finding an existing HubSpot contact, and avoiding a duplicate one, calls for a single dependable key. In Anthropic's Small Business plugin, the `crm-autopilot` skill searches on such a key using an exact match that disregards letter case. It also fills in that key on every contact it creates, with no exceptions. The contact property serving as this primary identifier for lookup and deduplication is `email`.